**Multi-tenancy and the Claude apps gateway**

Multi-tenant operation, meaning several OIDC issuers served by one server, is not supported by the Claude apps gateway. This self-hosted service, which signs Claude Code developers in through a corporate identity provider and forwards their requests to a model provider, accepts one issuer per gateway. Serving a second issuer means running a separate gateway instance for it.